**Comparing active people with assigned seats in Claude**

An owner on a Claude Team or Enterprise plan may want to see active members next to assigned seats, perhaps for a single product such as Claude Design. Choosing a product in the dropdown of the Active members and assigned seats chart narrows it that way. That chart belongs to "Who's using Claude?" on the Analytics Overview page, along with groups and members. For weekly active members, pull requests created in Code or Cowork sessions, the place to look is the Summary on the same page.